**Where do an MCP server's tools get configured on an agent?**

*I listed an MCP server under `mcp_servers` when creating a Claude Managed Agents agent. Where do I configure its tools, and do I point to the server by URL?*

Point to it by name. Add an entry of `type: "mcp_toolset"` to the agent's `tools` array and set the required `mcp_server_name`. The value is 1 to 255 characters long and must match the name of a server in the agent's `mcp_servers` array. For a server named `tickets`, the entry is:

```json
{"type": "mcp_toolset", "mcp_server_name": "tickets"}
```

An agent may have at most 256 tools across all of its toolsets. The request goes to `POST /v1/agents` on the Claude API, which is in beta and requires `managed-agents-2026-04-01` in the `anthropic-beta` header.